Changing a font's format, porting its files to a new environment, or adding to, deleting or substituting any of its originally distributed components, partly or wholly, each creates a derivative. Under the SIL Open Font License Version 1.1, any derivative made in one of these ways is called a "Modified Version". The definition is part of the license text that covers the fonts listed in the third-party notices of Anthropic's anthropics/skills repository.